Only 13% of tasks on a SWE-bench Pro subset failed when Claude Opus 5.5 ran at `low` effort, so few needed a second, costlier run. Sending those to `high` brought the total to about $0.17 USD per task, failed attempts included, and about 97% solved. That is a little over half the $0.29 USD of running everything at `high`, which solved 95.3%. A `medium` first pass gave about 97% for about $0.24 USD. Anthropic derived these numbers task by task for the policy of re-running failures at higher effort.